# Briefing: safeguards in the deal-team-summary skill

**Subject.** `deal-team-summary` is a skill in the Corporate Counsel Plugin (corporate-legal), published in Anthropic's GitHub repository anthropics/claude-for-legal. It pulls M&A diligence findings together into a briefing pitched to its reader, whether that is an exec summary for leadership or a working summary for the team.

**Privilege.** The brief template begins with a work-product header and this notice:

> This brief aggregates privileged diligence findings and inherits the sources' privilege and confidentiality status. Distribution beyond the privilege circle (including to broader business teams) can waive privilege — confirm the distribution list matches the privilege circle before sending.

**Who sends it.** The skill drafts the brief and does not distribute it. A human sends it.

**Who judges.** Materiality was decided at extraction time, and the skill only reports those calls. When a finding calls for action, the skill surfaces the decision and leaves what to do about it to the deal team.

**Separation of matters.** The skill directs Claude to read `## Matter workspaces` in the practice-level CLAUDE.md. For in-house users the feature is off by default (`Enabled` is `✗`), and practice-level context is used. Where it is on and no matter is active, Claude is to ask which matter applies; the user can run `/corporate-legal:matter-workspace switch <slug>` or say `practice-level`. Claude then loads that matter's `matter.md` and writes output into the matter's own folder. Files from a different matter stay unread unless `Cross-matter context` is `on`.